**Worked Example: One Vulnerability's Path Through Checkmarx**

Suppose a development team is preparing a release and its code contains a vulnerability. The steps below follow that flaw through Checkmarx, an application security platform whose detection engine and agents draw on Claude's reasoning. The behavior at each step is as Checkmarx's Claude Marketplace listing describes it.

**Step 1: The flaw is detected.** Checkmarx Fusion SAST (static application security testing) examines the code. It pairs deterministic scanning with reasoning from Claude, an approach that the listing credits with uncovering the most comprehensive set of exploitable vulnerabilities. The flaw becomes a finding, one of several from the scan.

**Step 2: The finding is ranked.** Triage Assist, the prioritization agent, orders every finding according to its real-world risk in this team's own environment. What the team receives is a prioritized list of attackable vulnerabilities to work through.

**Step 3: A fix is drafted.** Remediation Assist, the fix agent, takes the prioritized vulnerability and produces a fix that is ready for review. A developer begins from that proposed change, which cuts the time spent writing a patch from scratch.

**Throughout: the status is shared.** Checkmarx One records where things stand across findings, triage, and remediation in a unified view. A security analyst checking on the flaw and the developer reviewing its fix are looking at the same picture, whichever stage the vulnerability has reached.